Lena maintains data pipelines and likes to hand Claude Code long cleanup jobs. Her company recently moved to Claude Models on Google Cloud (Anthropic managed), the Claude API that Anthropic runs and that is reached through a Google Cloud project. She wonders whether anything reviews a command before Claude executes it, and she has started drafting a wrapper script to do that job.

Auto mode in Claude Code includes such a review. In auto mode, Claude Code asks Claude Models on Google Cloud (Anthropic managed) to check Claude's actions before they run. This is the default behavior with the provider.

Because a session can also run without these checks, Lena can verify them. On a direct connection with Claude Code v2.1.319 or later, she sends a prompt in auto mode, waits for the reply, runs `/status`, and looks for `Enabled` in the **Auto mode server** row.